# Decision Guide: Scoping a Report with the earnings-analysis Skill

These questions help scope a job for the earnings-analysis skill in the earnings-reviewer agent plugin of Anthropic's financial-services GitHub repository. The skill writes earnings updates, which analyze quarterly results for companies already under coverage. An initiation report, which covers the complete company, calls for a different skill.

**How long should the document be?** By the skill's figures, 8-12 pages and 3,000-5,000 words describes an earnings update. A request for 30-50 pages and 10,000-15,000 words describes an initiation report.

**How many exhibits are expected?** An update carries 1-3 summary tables and 8-12 figures. An initiation report carries 12-20 comprehensive tables and 25-35 figures.

**How much company background is wanted?** A brief mention fits an update. Devoting 6-10 pages to background is a trait of an initiation report.

**Is a spreadsheet model needed?** An initiation report requires an XLS model, while an update treats it as optional. Accordingly, the XLS skill for model updates is an optional dependency and is not required for earnings updates.

**What must be available if the job is an update?** Two dependencies are required: Python with matplotlib, pandas and seaborn to generate charts, and the DOCX skill to create the report.

**What is the output called?** The update's file name follows the pattern `[Company]_Q[Quarter]_[Year]_Earnings_Update.docx`, and the skill's example is `Nike_Q2_FY24_Earnings_Update.docx`.